Since his projects already live in `~/code`, Lars, a firmware developer, plans to let Claude's sessions work from that folder on his Linux box. With the runner of a Claude Code self-hosted environment (public beta on Team and Enterprise plans), that choice could cost him files.

The `--base-dir` flag of `claude self-hosted-runner` takes an absolute path that the runner can write to or create. The runner creates the directory at startup, then checks out repositories and creates per-session directories under it. It treats whatever it finds at `<base-dir>/<repo-owner>/<repo>` as its own clone, and it can reset that clone and overwrite or delete files in it.

Lars should give it a directory dedicated to the runner, neither his home directory nor a folder of his own clones:

```bash
claude self-hosted-runner --environment-secret-file '/etc/claude/environment-secret' --base-dir '<writable-dir>' --lock-to-account '<your-email>'
```

Here `<writable-dir>` is that dedicated path, and `--lock-to-account` limits the runner to his own sessions.